`fixtures/README.md` in anthropics/anthropic-sdk-php describes the shared accumulator snapshot fixtures, the test cases for the code that folds streaming events into a complete message. It states that these files are "byte-identical across every Anthropic SDK". The copies in the PHP repository are therefore not PHP-specific variants; by the README's account, each Anthropic SDK carries the same bytes.